**Q: I'm building a `SessionStore` adapter for the Claude Agent SDK. To save space, can I drop fields I don't care about, or regroup entries by type?**

No on both counts. The values that reach `append` have the type `SessionStoreEntry`, an object shaped like `{ type: string; ... }`, and your adapter should handle them as opaque JSON-safe data. The contract, the same in TypeScript and Python, has three parts:

1. Persist the entries in the order you received them.
2. Return them from `load` in that same order.
3. Make every returned entry deep-equal to the entry that was appended.

Stripping a field breaks the deep-equality rule, and returning entries grouped by `type` breaks the ordering rule. Store each entry whole and give it back unchanged.